# Running total or daily series: choosing the shape of a cost query

Spend monitoring in a Claude Enterprise organization usually begins at the cost endpoint of the Usage and Cost Analytics API, which reports spend over a date range and can break it down by member. Its output tells you whom to examine; `GET /v1/organizations/spend_limits/effective` in the Spend Limits API then shows the limit that applies to each person. The cost endpoint requires `read:analytics`, and a single Admin API key can serve both APIs if the primary owner selected all the needed scopes when creating it.

**Choose a running total to learn who has spent the most this month.** In the Python SDK:

```python
import anthropic

client = anthropic.Anthropic()

cost_rows = client.beta.organization.analytics.cost.list(
    starting_at="2026-06-01T00:00:00Z",
    actor_types=["user_actor"],
    group_by=["actor"],
    limit=1000,
)
```

The result holds one row per member, sorted by default from highest spend down.

**Choose a daily series to learn whose usage is changing quickly.**

```python
cost_rows = client.beta.organization.analytics.cost.list(
    starting_at="2026-06-09T00:00:00Z",
    ending_at="2026-06-23T00:00:00Z",
    time_bucket_width="1d",
    actor_types=["user_actor"],
    group_by=["actor"],
    limit=1000,
)
```

Here a member appears once for every day with usage, and all pages must be read to assemble each full series. Collect the rows under `group.actor.user_id`, add up the most recent 7 days and the prior 7 days, and flag members whose newer total exceeds the older one by a multiple you pick, such as three. Recent cost figures can still change and the last day might be partial; shift both dates back 1 day to exclude it. A flagged member's cap can be adjusted with `POST /v1/organizations/spend_limits`, or you can contact the member.